**Legacy zero data retention (Legacy ZDR)**

Legacy zero data retention, or Legacy ZDR, is a data handling arrangement for the Claude API. Under it, Anthropic does not store customer prompts or responses at rest once the API response has been returned. The exception is storage needed to comply with law or to combat misuse. Anthropic's feature eligibility table lists the API features that the arrangement covers.